**Q: We handle our tickets in Zendesk, and I'm pretty new to all this. Which help desk does Anthropic's Customer Support plugin come with, and is ours anywhere on its list?**

The help desk falls under the category that the Customer Support plugin calls "support platform," written in its files as the placeholder `~~support platform`. The included server for that category is Intercom. Zendesk does appear, as one of three other options: Zendesk, Freshdesk and HubSpot Service Hub. The plugin, which lives in the anthropics/knowledge-work-plugins repository on GitHub, describes its workflows by category rather than by product, and its `CONNECTORS.md` says that any MCP server in a category works. Zendesk is also one of the tools that the file names when explaining what `~~support platform` might mean.